A telephony specialist wants to add material about Zoom's calling features to the Zoom plugin for Claude and is tempted to create a fresh folder with a name of his own choosing. He first checks whether a standard name already exists.

One does: `phone`. The naming conventions in the plugin's CONTRIBUTING.md (`partner-built/zoom-plugin` in anthropics/knowledge-work-plugins) say to keep canonical skill folder names aligned with `skills/start/SKILL.md`. The current canonical folders include:

- `general`, `rest-api`, `webhooks`, `websockets`, `meeting-sdk`, `video-sdk`, `zoom-apps-sdk`
- `rtms`, `team-chat`, `ui-toolkit`, `cobrowse-sdk`, `oauth`, `zoom-mcp`
- `contact-center`, `virtual-agent`, `phone`, `rivet-sdk`, `probe-sdk`

The guide introduces this list with the word "include" and names `skills/start/SKILL.md` as the file to stay aligned with, so he compares his folder choice with that file before submitting.